**My parser reads `error.request_id` and gets nothing on a Claude API beta header failure. Is the ID missing?**

It's present, one level higher than you're looking. In the `400` body that the Claude API returns for a bad `anthropic-beta` value, `request_id` is a top-level field beside `type` and `error`. The nested `error` object holds its own `type` and the `message`:

```json
{
  "type": "error",
  "error": {
    "type": "invalid_request_error",
    "message": "Unexpected value(s) `invalid-beta-name` for the `anthropic-beta` header. Please consult our documentation at platform.claude.com/docs or try again without the header."
  },
  "request_id": "req_011CcnGfC9fELffo2EALu4Wd"
}
```

Watch the two `type` fields as well: the outer one is `"error"`, while `error.type` is `"invalid_request_error"`. You get this body for an invalid beta name and for a beta your organization can't access.